One script at a moving company tries to do everything on the worker machine: create the agent, then answer its calls to the internal truck-assignment server. To make that run, the developer has copied the Claude API key onto that machine.

Claude Managed Agents (beta) splits the wrapping of a Model Context Protocol (MCP) server into two steps with different credentials.

First comes declaration. A script lists the server's tools and declares each on the agent as a `custom` tool. It authenticates with the Claude API key (`ANTHROPIC_API_KEY`) and runs wherever agents are created, not on the worker host.

Second comes serving. The self-hosted sandbox worker connects to the same MCP server and handles the calls, authenticated with the environment key, which authorizes posting custom tool results. The API key can come off that host. On Claude Models on Google Cloud (Anthropic managed), a self-written worker uses Google Cloud credentials instead.